# Design note: choosing addresses for a Claude Tag authorization server

**Context.** Our APIs run at `api.example.com`. We want Claude Tag to obtain access tokens for them from our OAuth 2.0 authorization server, so we need a token endpoint address and an audience that the Claude Tag console accepts.

**Token endpoint candidates**

*An internal name or a bare IP address.* Ruled out. The endpoint needs a domain name and must be reachable from the internet over HTTPS. Private-network names and IP addresses are refused, as are Anthropic-owned hosts and cloud token-exchange hosts.

*`https://api.example.com/token`.* Ruled out. It shares a host with the APIs and has no folder of its own. On a shared host the address would need one, as in `https://api.example.com/oauth2/token`.

*`https://auth.example.com:8443/oauth2/token`.* Ruled out because of the port. The console drops `:443` but permits no port number in the address, and likewise no query, fragment, or sign-in details.

*`https://auth.example.com/oauth2/token`.* Chosen. The host differs from the API host, the path has no spaces or special characters, and the length is far below the 256-character maximum.

**Audience**

The audience is the value that identifies our server as the token's recipient, and there are two ways to set it.

1. Enter our issuer identifier in **Issuer URL**. It must be HTTPS and share the token endpoint's host, so `https://auth.example.com` qualifies and `https://login.example.com` would not.
2. Leave **Issuer URL** empty, which suits a server that requires the token endpoint URL as the audience. The audience then becomes the endpoint address as stored by the console, which lowercases the host, removes a bare trailing slash, and preserves the rest as typed.

Our server accepts its issuer identifier as the audience, so we take option 1.